**Twenty minutes after responding, the Safety Case hasn't moved**

*Q: New here, sorry if this is obvious! I saved our findings to the bucket twenty minutes ago and the case still says `open`. Did I break something, or should I just go get lunch?*

Go get lunch. In Enterprise Frontier Safeguards (beta), writing a response file (your team's findings on a Safety Case) doesn't change the case status right away. Anthropic checks the `review-responses/` prefix on a schedule, so `status.type` in the Safety Case file can stay `open` for a while after a perfectly good upload. Allow a day.

Should the status still read `open` a full day after you wrote the file, check the file against the validity rules and replace it. Anthropic doesn't tell you when a file is invalid.